Matching problem sets are practice materials that Claude generates to complement course content. Claude organizes the exercises by difficulty and adds appropriate scaffolding or solution frameworks. One example prompt is: "Create a separate homework assignment document with 15 integration by parts problems organized by difficulty. Include worked solution templates showing the u and dv selection, but leave the actual integration steps blank for students to complete."